Ads for a solar panel installer are being shown more than ever, yet signed contracts are flat. The growth manager needs to find the step where people drop away. Is it after seeing the ad, after reaching the site, or during the sales conversation?

The Windsor.ai for CRM & Pipeline plugin in the Claude marketplace includes a command that lays out every step:

```
/full-funnel
```

It shows the funnel from ad impressions to won deals in six steps: impressions, clicks, GA4 (Google Analytics 4) sessions, leads, deals and won deals. It also gives the rate between each step. Those rates answer the manager's question, because he can read down the sequence and see whether the weak one is, for example, from GA4 sessions to leads or from deals to won deals.